`resource_id` in the path `DELETE /v1/sessions/{session_id}/resources/{resource_id}` identifies which mounted file to remove from a Claude Managed Agents (beta) session. The value is the session resource's `id`, which looks like `sesrsc_01ABC...` and is returned both when the resource is added and when resources are listed. Python passes it positionally, with the session as a keyword argument:

```python
client.beta.sessions.resources.delete(resource.id, session_id=session.id)
```